One shell configuration can serve application code and terminal commands alike on Claude Models on Google Cloud (Anthropic managed). The SDK client, which is in beta, reads the project and workspace from the environment, and so does an `ant` CLI version that supports this offering (update to the latest, since unsupported versions ignore the settings). Supply your Google Cloud project ID and your `wrkspc_` workspace ID through these two variables:

```bash
export ANTHROPIC_GOOGLE_CLOUD_PROJECT="my-project-id"
export ANTHROPIC_GOOGLE_CLOUD_WORKSPACE_ID="wrkspc_01AbCdEf23GhIj"
```